Explicit state handles, as described in the Model Context Protocol (MCP) proposal SEP-2567 (created 2026-03-11), are identifiers that a server returns from a creation tool and accepts on later calls. They let each piece of state have its own scope. In the proposal's example, an orchestrator calls `create_basket()` a single time and gives the returned `basket_id` to every subagent. Each subagent then calls `create_browser()` itself and receives a separate `browser_id`. The model chooses what is shared and what is isolated, item by item, with no single scope forced on everything.